A search for a children's medicine label can come up empty, and some Claude API applications have no web search at all. Both situations should end the same way: no dose recalled from memory, and a pointer to the child's doctor, a pharmacist or the label's own dosing chart. That fallback is specified by the medication dosing block, the `<medical_guidance>` text a developer adds to the system prompt, in its Claude Haiku 5.5 and Claude Sonnet 5.6 versions and in the version Claude Opus 5.5 shares with Claude Sonnet 5.5, Claude Fable 5.1 and others.